Any of the three settings on the tool-use-clearing edit may be left out when configuring context editing, a beta Claude API feature, from C#. A setting that is supplied gets a dedicated type of its own. On `BetaClearToolUses20250919Edit`, `ClearAtLeast` accepts a `BetaInputTokensClearAtLeast` (5000, for instance), `Keep` accepts a `BetaToolUsesKeep` (3, for instance), and `Trigger` accepts a `BetaInputTokensTrigger` (30000, for instance). This edit sets two of them and omits `ClearAtLeast`:

```csharp
new BetaClearToolUses20250919Edit
{
    Keep = new BetaToolUsesKeep(3),
    Trigger = new BetaInputTokensTrigger(30000)
}
```